**Two legal values, one failed request on Claude Opus 4.8**

Each value in this fragment is the one that Claude Opus 4.8 permits on Claude API version `2023-06-01`, but sending them together yields a 400 error:

```json
{"temperature": 1, "top_p": 0.99}
```

The cause is the pairing of `top_p` with `temperature`, which also fails on every other Claude 4.7 or later model, Mythos Preview, Opus 4.6, Sonnet 4.6, Opus 4.5 and Haiku 4.5. Send at most one of the two. A model that accepts `top_k` lets it accompany whichever field remains.